**Briefing: reading a Regulatory Feed Check digest**

The digest titled "Regulatory Feed Check — [date]" is produced by reg-feed-watcher, a skill in the regulatory-legal plugin of Anthropic's claude-for-legal repository that filters regulatory feeds by materiality.

**Top of the page.** The digest states the period covered, the feeds checked and the number of items found. A Bottom line follows, giving the gaps that need action and the top 3.

**Three tiers.** Under 🔴 Always material, each entry recommends running policy-diff against the policy likely to be affected. Next comes 🟡 Review-worthy. Last is 📝 FYI, which holds titles and links only.

**Entry contents.** Every item above FYI has been enriched with four things: one line on what changed, a relevance hook tying it to the reader's practice, a link to the source, and an effective date or comment deadline if applicable. FYI items are counted and not summarized one by one.

**Proposed rules.** Any NPRM (proposed rule) ranked above "skip" shows its comment deadline, a value the Federal Register API returns as structured data. Where the plugin's CLAUDE.md enables comment tracking, that NPRM has also been added to `comment-tracker.yaml` as "undecided", with the default comment decision owner from CLAUDE.md. Near its end, the digest gives the updated last-check timestamp and counts the NPRMs with open comment decisions, which `/regulatory-legal:comments` reviews.

**The warning.** The closing footer says the citations were AI-generated and have not been checked against a primary source, and that such citations are sometimes fabricated, misquoted or stale. Before acting on an item, the reader is told to check its accuracy, effective date and current status using Westlaw, the firm's research platform or the issuing authority's website. Source tags show where each citation came from, and those marked `verify` carry higher fabrication risk and should be checked first.